A craft brewery tracks fermentation tanks through forty tools on an in-house MCP (Model Context Protocol) server. The developer fears retyping all forty definitions for a Claude Managed Agents (beta) agent in a self-hosted sandbox.

Most of that work is unnecessary. The SDK's client-side MCP helpers, such as `async_mcp_tool()` in Python, `mcpTools()` in TypeScript and `mcp.NewBetaTools()` in Go, convert the server's tools into runnable tools for the worker. They preserve names and descriptions, and most schemas go through unchanged.

Edit only the declarations that break a Managed Agents API rule, by renaming, trimming or inlining:

- `name`: unique, 1–128 letters, digits, underscores or hyphens, with no built-in tool name and no `mcp__` or `ant__` prefix.
- `description`: required and non-empty.
- `input_schema`: no `$ref`-style keywords, no top-level `oneOf`, `anyOf` or `allOf`, and valid property names.
- `tools` array: 256 entries at most.